**Concurrency during a latency benchmark on the Claude API: match production, or just pick something?**

It depends on what you are testing. For a measured latency search, in which many latency changes are weighed on an eval, the general rule is to settle total concurrency up front, along with the decision rules, and leave it fixed from the first stage to the last.

The exception covers two levers: concurrency itself, and items per request. When either one is the change under test, you time the whole job at production's concurrency instead. A search comparing models and effort levels holds one fixed value throughout, while a trial that puts more items into each request is timed as a whole job at production's concurrency.